Curious how busy Claude gets during a migration, Anil has been scrolling through Claude Code transcripts and tallying tool uses by hand.

A mod, a plugin whose JavaScript handlers (hooks) run inside Claude Code, can keep the tally. Its hooks module, `hooks/register.js`, exports `register(on)`, which Claude Code calls once when the mod loads:

```javascript
let calls = 0

export function register(on) {
  on('tool.call', async ($, e, next) => {
    calls += 1
    $.ui.invalidate('ui.render')
    return next(e)
  })
}
```

The `tool.call` hook fires each time Claude is about to use a tool. `$.ui.invalidate('ui.render')` asks Claude Code to draw the interface again, and `return next(e)` lets the tool run as usual. Because `calls` is declared at the top of the file, hooks in that file share it, so Anil can add a second hook that displays the number.